A volunteer's generated newsletter looks cluttered: bright headings in several colors, text of nearly equal size everywhere, and paragraphs jammed together. He asks what a more professional Word document would do differently.

The docx-js.md tutorial for the `docx` JavaScript library, found in the Resume Generator demo of Anthropic's claude-agent-sdk-demos repository, sets out styling principles that address each complaint. Font sizes should create a visual hierarchy, with titles larger than headers and headers larger than body text. Paragraphs should get `before` and `after` spacing. Margins should stay consistent. Color should be used sparingly, with titles and headings defaulting to black (000000) and shades of gray.

The tutorial's own Title style follows them:

```javascript
{ id: "Title", name: "Title", basedOn: "Normal",
  run: { size: 56, bold: true, color: "000000", font: "Arial" },
  paragraph: { spacing: { before: 240, after: 120 }, alignment: AlignmentType.CENTER } }
```